A support lead named Tomás copies ticket text out of Jira, pastes it into Claude, copies the answer back, and then retypes a summary in Slack. He is acting as the courier between Claude and his own tools.

Connectors in Claude Cowork remove that step. A connector plugs Claude into a system where work already lives, such as Slack, Salesforce, Microsoft 365, Jira or a company's internal tools. It gives Claude the context to understand a task and also the ability to act on it. Access runs in both directions: with a connector enabled, Claude can read the data and write back, which includes updating a ticket, drafting a reply, posting to a channel or saving a file. With Jira and Slack connected, Tomás can ask Claude to update the ticket and post the summary itself.